The update response of `POST /v1/organizations/workspaces/{workspace_id}/rate_limits/{rate_limit_id}`, in Claude's Rate Limits API (Admin API, not on Claude Platform on AWS), is a single object describing the rate limit group that was targeted. It has six fields: `workspace_id`, `rate_limit_id`, `type`, `group`, `models` and `limits`. The `type` is `workspace_rate_limit`. Its shape matches one item of the `data` list that the workspace list endpoint returns.